mTLS certificate rotation in Claude Code means replacing the client certificate and key files at the same paths that `CLAUDE_CODE_CLIENT_CERT` and `CLAUDE_CODE_CLIENT_KEY` point to. A running session picks up the replacement without a restart. When an API request fails with a connection-level error, such as a connection reset or a TLS handshake error, Claude Code re-reads both files and retries with the new pair. Before v2.1.232, connection errors didn't trigger a re-read, so the loaded pair stayed in use until Claude Code next applied settings or was restarted.